The source-management skill of Anthropic's Enterprise Search plugin offers four measures for preventing rate limits on MCP-connected tools. Before querying a tool, check whether it is likely to hold relevant results, which avoids unnecessary API calls. Prefer targeted queries to broad scans when possible. Batch requests for digests where the API supports batching. If a search was just run, avoid re-running the same query immediately, a habit the skill calls cache awareness.